**Q: Can I paste the Claude Opus 5.6 slow-command reminder into my system prompt once, instead of sending it as a system message after slow commands? It seems simpler.**

You can, but it helps less. The reminder is the text that asks the model to make slow tests, builds, and scripts finish sooner. In Anthropic's testing with Claude Opus 5.6, sending it as a system message cut average time by about 15 percent, with similar quality and slightly higher cost. Placing the same words in the system prompt cut time by about 8 percent. For the larger gain, have your application send the message whenever a command exceeds 15 seconds, up to once per minute, and keep each one in the history.